# Code review: an `AskUserQuestion` handler with four problems

A teammate submitted this `canUseTool` callback for an app on the Claude Agent SDK for TypeScript. The callback receives Claude's approval requests and its clarifying questions, which arrive under the tool name `AskUserQuestion`. The helper `prompt` prints a string and returns the line the user types.

```typescript
canUseTool: async (toolName, input: any) => {
  if (toolName === "AskUserQuestion") {
    const answers: Record<string, string> = {};
    for (const q of input.questions) {
      answers[q.header] = await prompt(q.question);
    }
    return { behavior: "allow", updatedInput: { answers } };
  }
  return { behavior: "allow", updatedInput: input };
}
```

**Comment 1: wrong key.** Every question has `header`, `question`, `options` and `multiSelect`. Answers are keyed by the question text, so write `answers[q.question]`. The user also never sees the choices, so print each option's `label` and `description` with a number.

**Comment 2: missing `questions`.** The `PermissionResult` must pass the original array back:

```typescript
return { behavior: "allow", updatedInput: { questions: input.questions, answers } };
```

**Comment 3: numbers are not translated.** Once options are numbered, a typed `2` should become that option's label. Split on commas, keep valid numbers, join labels with `", "`, and fall back to the raw text when nothing valid remains:

```typescript
function parseResponse(response: string, options: any[]): string {
  const indices = response.split(",").map((s) => parseInt(s.trim()) - 1);
  const labels = indices
    .filter((i) => !isNaN(i) && i >= 0 && i < options.length)
    .map((i) => options[i].label);
  return labels.length > 0 ? labels.join(", ") : response;
}
```

When `q.multiSelect` is true, tell the user to enter numbers separated by commas.

**Comment 4: blanket approval.** Routing on `toolName` is correct. The final `return`, however, allows every other tool request that reaches the callback, such as `Bash` or `Write`. That line is an example shortcut, so replace it with a real approval prompt before merging.